`@anthropic-ai/sdk`, Anthropic's TypeScript SDK, needs to be at its latest version in any project that uses the Claude Managed Agents session tool runner. The runner, created with `client.beta.sessions.events.toolRunner`, is meant to execute custom tool calls that are allowed, but an older runner can run a call that was denied. The package is installed from npm.

```bash
npm install @anthropic-ai/sdk
```